**My client called back after I built a quote in Claude with the MGT Quoting plugin, and now they want a higher limit and an extra coverage. I assume that means starting a fresh quote from scratch?**

Starting over isn't necessary. The MGT Quoting plugin, which licensed agents use to quote MGT small-business commercial insurance, lets you change a quote in conversation. You can tell Claude to adjust limits, coverages, or business details, so your client's higher limit and added coverage both fall within what can be edited. Once you make the change, Claude re-validates the quote and re-rates it, so the edited version goes through validation and rating again.